During a database migration, a column holding customer identifiers was cut short at a company whose inventory-forecasting assistant serves garden centers. The assistant calls Claude on Vertex AI and tags each request with that value. For a week nobody noticed, because every call succeeded.

The values were user profile IDs: the `uprof_` identifiers that `POST /v1/user_profiles` returns, which attribute requests to an end customer. On Vertex AI, and on Amazon Bedrock as well, a successful response doesn't confirm that the ID matches an existing profile. A normal reply from Claude is therefore no evidence that attribution is working.

The team has to get the ID right on its own side. That means storing the full `uprof_` value on the customer record, since the create call isn't idempotent, and linking the Google Cloud project (the AWS account for Bedrock) to the organization where the profiles were created before sending IDs.